A designer who wants to avoid a familiar default look has three options, according to Nate Parrott of Anthropic. One is to name the fonts and colors directly. Another is to supply a moodboard, meaning a collection of images for inspiration. The third is to have Claude propose font-and-color pairings and trade reactions until one feels right. Parrott's reason, given in July 2026, is that Claude falls back on one of its favorite aesthetics when nobody directs it. The advice concerns Claude Design, the Anthropic product, in beta, for creating visuals together with Claude.